A university's course-catalog assistant runs on a `claude-opus-5-5` deployment in Microsoft Foundry. Knowing that Claude Opus 5.5 can write faster, a developer adds `speed: "fast"` to the request, and the call comes back with an error.

On Microsoft Foundry, speed belongs to the deployment rather than to the request. Each deployment returns an error for any `speed` value it does not support, even when the underlying model supports that speed, so a `claude-opus-5-5` deployment rejects `"fast"`.

Fast mode on Foundry has its own model IDs ending in `-fast`. The fix has two parts: send the requests to a deployment of `claude-opus-5-5-fast`, and remove `speed` from them entirely. That deployment runs the same model with a faster inference configuration, giving up to 2.5x higher output tokens per second at premium pricing.